Last spring, an HVAC contractor named Dale agreed to a marketing "plan" over the phone and later couldn't say which individual spending moves he had accepted. He would like each one put to him separately.

Anthropic's Small Business plugin builds this into its ad-manager skill, which tells Claude not to bundle changes behind one approval. An owner who says yes to "the plan" has not said yes to several separate money decisions; the skill warns that bundling is how a USD 400 adjustment becomes a USD 2,000 one nobody remembers agreeing to.

Its bad example packs four moves into one "Sound good?": pausing a campaign, raising another's budget, narrowing the geography and publishing two ads. The fix is four blocks and four yeses, in priority order. The change that saves money comes first, because it is the easiest to approve and it funds the rest.